**If a colleague changes an outside guest's access level on an artifact before the guest has even accepted, nothing gets logged, right? I figured only changes to live access count.**

Both cases are logged. The Compliance API activity type `claude_artifact_invite_role_updated` records that a member changed the access level of an email invitation to an artifact for someone outside the organization. It applies whether the invitation was still pending or had already been accepted.

You will find the activity in the artifact owner's organization, and its `actor` is the member who made the change. This request lists them:

```
GET /v1/compliance/activities?activity_types[]=claude_artifact_invite_role_updated
```